A Java team runs a writing assistant for crime novelists. They want a plan for the moments when Claude declines a request, and so far they have only a hand-written retry wrapper that nobody trusts.

Anthropic's SDK repositories include runnable programs for this case: the refusal-fallback examples, also called the `fallbacks` examples, which deal with falling back after a refusal. They sit in the `examples/` directory of every Anthropic SDK repository except Rust, which means Python, TypeScript, Java, Go, Ruby, C# and PHP.

The examples cover three topics:

- client-side middleware registration
- fallback state
- the server-side `fallbacks` parameter

This team should open `examples/` in `https://github.com/anthropics/anthropic-sdk-java` and read the refusal-fallback programs before extending their wrapper. Those programs give the exact Java syntax for all three topics.